"Can I just delete it?" a junior developer asks in chat, pasting a log line from the kiln-scheduling agent of a pottery studio: `something already exists at the memory store's path`.

Not before one check. The line comes from a self-hosted worker for Claude Managed Agents (beta), and it has two causes. Either another session on the same filesystem is using that path, or an earlier session's worker was killed before teardown and its directory stayed behind.

Look for a worker that still runs a session using the path. If there is one, leave the directory alone, because that worker removes it when it finishes with the session. If there is none, remove the directory that the log line names, knowing that any edits in it that had not synced are lost. Then send the idle session a `user.interrupt` event so its work is queued again and the mount is retried.